**Unstructured text or a startup error: two symptoms of one mistake**

On versions before v2.1.205, a Claude Agent SDK agent that was asked for structured output (JSON matching a schema) could hand back unstructured text with no warning. On v2.1.205 and later, the same mistake stops the run as it starts and produces an error that names what is wrong. The mistake is a structured output schema that isn't valid JSON Schema, which older versions silently ignored and newer ones refuse to run with.